**Q: My understanding is that a Claude for Office bootstrap response can be partial, and that an extra key the add-in doesn't recognize won't break anything. Is that so?**

Both points hold. The bootstrap endpoint, which an admin hosts to serve per-user config, answers with `200 OK`, `Content-Type: application/json`, the CORS header (`Access-Control-Allow-Origin: https://pivot.claude.ai`) and a body that is a flat JSON object.

Every field in that object is optional, so you return only what differs for the calling user. Unknown keys are ignored. That means you can add a field that the current add-in version doesn't read yet, and it takes effect once a version that reads it ships.